A consultant advises three clients: a reseller of support bots, a bike-share operator and an architecture firm. Each is attaching its own encryption key and asks how far records of Anthropic staff views will reach afterward.

Attaching a customer-managed encryption key (CMEK) can turn on Access Transparency, the feature that writes those records. The first case that fits an organization decides where:

1. **Offering Enterprise Frontier Safeguards to customers.** For the organization carrying customer traffic, here the reseller, it turns on one workspace at a time, not organization-wide.
2. **Claude Platform, Claude Platform on AWS, or Claude Models on Google Cloud (Anthropic managed).** It turns on only for the workspace the key is attached to. The bike-share operator, on Claude Platform, lands here.
3. **Claude Enterprise.** It turns on for the whole organization but doesn't cover content in claude.ai. This is the architecture firm's case.